Across two terminal windows, Bao wants a strong model designing a database schema and a lighter one tidying documentation. His habit is to open each window and switch inside it, which keeps changing the model his next session starts on.

In Claude Code, typing `/model <name>` saves the choice as the default for new sessions. The `--model` flag and the `ANTHROPIC_MODEL` environment variable work differently: they apply only to the session launched with them. To run different models in different terminals at the same time, Bao should launch each with its own flag rather than switching with `/model`.

First terminal:

```bash
claude --model opus
```

Second terminal:

```bash
claude --model sonnet
```

The `opus` alias is the recommended starting point for most coding and complex, multi-step work, while `sonnet` suits lighter, well-scoped tasks.